**Architecture review: does our tracing plan survive a platform or model change?**

The team proposed using OpenTelemetry API tracing, in which Claude Platform emits spans for model requests and tool use and delivers them to a destination, the OTLP endpoint that we register. The reviewers asked four questions.

*If we move from the Claude API to a cloud platform, do we lose tracing?* Not on Claude Platform on AWS or Claude Models on Google Cloud (Anthropic managed). On those two and on the Claude API, tracing is available for both the Messages API and Managed Agents, with all models.

*What is the zero data retention (ZDR) status of a span?* It matches the feature that produced the span. API tracing is listed as eligible, with `/v1/messages` as the applicable endpoint and restrictions for Covered Models. Claude Managed Agents isn't eligible for ZDR, so moving a workload from the Messages API to Managed Agents keeps tracing available but changes that status.

*Does ZDR eligibility imply HIPAA eligibility?* It doesn't. The HIPAA status of API tracing is "Not eligible". Organizations under HIPAA can export metadata.

*Who holds the trace data afterward?* The service that we pick. Once spans are delivered, they're outside Anthropic, and that service's retention and access controls apply. Spans from SDK tracing, which cover our client, take a separate route: they go straight from our environment to our exporter.

The reviewers approved the plan and recorded one action, which is to look up how long our observability service keeps delivered spans.